The tiktok-campaign-build skill, part of the Claude marketplace plugin TikTok Ads Skills by PaidSync.ai, plans a complete TikTok campaign from a short brief. Its listing says the plan covers the objective, the optimisation event, and the budget and bid. It also sets out ad groups with locations, audiences and placements, and ads whose ad text is counted to the limit.